**Which subagent handles a dispatched prompt**

A prompt typed into the dispatch input of Claude Code's agent view, a research preview, goes to the subagent it names, whether as the first word or as an `@name` mention. That choice wins over everything else. For prompts that name no subagent, the fallback is your `agent` setting, or the built-in catch-all `claude` agent when the setting is absent. To choose a different subagent for those unnamed prompts, open the view by running `claude agents` with the `--agent` flag.